**Test setup** in the Claude Console fails when an Enterprise Frontier Safeguards (EFS) Amazon S3 setup is made from the CloudFormation or Terraform copies in Anthropic's documentation. The deployment instructions in their headers don't make them safe to deploy, and their trust policies shouldn't be reused either. Where Anthropic's AWS organization ID belongs, these review copies show only the stand-in value `o-xxxxxxxxxx`.